A bookshop owner listed dates for her author-event posts but no times of day, and she asks when they will actually appear. In the social-content-engine skill of Anthropic's Small Business plugin, the send time of a HubSpot post is the `scheduledAt` field. When the owner has not specified otherwise, Claude is told to use noon local time in the owner's timezone, so her posts would be set for midday where she is. The value is written in ISO 8601 format and should include a timezone offset. It must also be in the future relative to the moment of the API call. The skill's example request shows the field this way:

```
"scheduledAt": "2026-06-03T10:00:00Z"
```

If she prefers another hour, she can name it and it replaces the noon default.